To read how Anthropic evaluated the safety of Claude Mythos 5 or Claude Fable 5, and what it decided about deploying them, open https://www.anthropic.com/claude-fable-5-mythos-5-system-card. One URL serves both models, so a team citing evaluation results for either can link to the same address. The page at that location is the system card for Claude Fable 5 and Claude Mythos 5.